Claude Tag is useful from the moment Claude is in a workspace, before any tool is connected. Claude works from the messages, files and discussion already in the channel. It can read through a thread or channels and say what matters, or find a specific thing and show where it came from. It can also turn a discussion into something concrete to work from, and it can run ongoing work on its own after a one-time setup, until someone stops it.